**The Claude Tag connect form filled in a Datadog host for me. Our account is on the EU site. Should I just add the EU host underneath it?**

Replace the prefilled host rather than adding yours next to it. Some services put a default host in the Claude Tag connect form's **Allowed websites** field, and that default may not match your account's region, so check it before you save. A Datadog key works only against the Datadog site your account lives on, such as `api.datadoghq.com` or `api.datadoghq.eu`. For an account on the EU site, the field should list `api.datadoghq.eu` in place of the default. The same check applies to other services that fill in a host.